A developer at a power trading firm is writing internal documentation for the desk's AI setup. She has to record exactly which calls become available when the team adds an energy research provider to Claude.

For the Energy Aspects connector, listed in the Claude marketplace, the answer is four tools, which are the named functions a connector provides:

```
get_ea_live_posts
get_insight_and_data
get_publications
get_timeseries_data
```

Three of the names echo the content types that the connector draws on. EA Live posts are intraday market commentary from analysts, publications are in-depth research with analysis and forecasts, and timeseries are quantitative data covering supply, demand, inventories, flows, and prices. The remaining tool is `get_insight_and_data`. She copies the four identifiers into her document exactly as written, with a note that the connector's material spans oil, gas, power, and related markets.